Facing an empty spreadsheet and a trade show eight weeks away, a content coordinator at a furniture manufacturer does not know what to schedule first.

The campaign-plan skill in Anthropic's marketing plugin, run with `/campaign-plan`, lays out a six-step process for building a content calendar:

1. **Start with milestones**: campaign launch, event dates, product releases and seasonal moments.
2. **Work backward**: decide what needs to be live and when, and check the production lead time.
3. **Map content to funnel stages**: cover awareness, consideration and conversion.
4. **Batch by theme**: group related pieces into weekly or bi-weekly themes.
5. **Balance channels**: avoid over-indexing on one, so the audience sees the campaign across touchpoints.
6. **Build in flexibility**: leave 20% of slots open for reactive or opportunistic content.

For him, the trade show date goes in first, and deadlines are counted back from it.